**Worked example: a "no violation" response in Google Cloud Storage**

Safety Case `rvc_01Hq3Zt8KpWv5NcR2yLbXs7D` arrived with the category `cyber`, and the reviewers concluded that the flagged messages broke no policy. A Safety Case, part of Enterprise Frontier Safeguards (beta), is Anthropic's request that a team investigate a set of messages. This team doesn't use the Safety Cases API, so it answers with a response file, the JSON document that tells Anthropic that the investigation happened and what it found.

**Step 1: the body.** Four fields are mandatory, and for this finding they are enough:

```json
{
  "schema_version": 1,
  "case_id": "rvc_01Hq3Zt8KpWv5NcR2yLbXs7D",
  "submitted_at": "2026-11-25T16:02:10Z",
  "determination": "no_violation"
}
```

The version is the number `1`, the only value that Anthropic accepts. The timestamp is the moment of responding, in ISO 8601 with an offset (`Z` here). `determination` covers the whole case and has two possible values, `violation` and `no_violation`. With `no_violation`, `policy_categories` is either absent or an empty list. A `violation` finding would have needed one to four confirmed categories, none repeated. The only other permitted field is `verdicts`, so a reviewer's name or comments can't go in the file.

**Step 2: the object name.** In Google Cloud Storage, the path begins with the organization's folder:

```text
<organization ID>/review-responses/rvc_01Hq3Zt8KpWv5NcR2yLbXs7D.json
```

On Amazon S3, the same file goes to `review-responses/<case_id>.json` with no leading folder. On both providers, the `rvc_` ID in the name has to equal the `case_id` inside.

**Step 3: the check.** A second reviewer compares the file with the validity rules before upload, because Anthropic sends no message when a response file is invalid.